**Q: SSH'd into my dev box, running Claude Code there. Voice input possible?**

No. Voice dictation in Claude Code, the `/voice` feature that turns speech into prompt text, depends on a local microphone, and it does not work in SSH sessions. Cloud sessions of Claude Code are excluded as well.

To dictate prompts, run Claude Code on the machine that has the microphone, sign in with a Claude.ai account (which dictation also requires), and turn it on with `/voice`. On the remote box you will have to type.